Tomás runs an MCP server that hands a logistics team's playbooks to AI agents. His home-made script copies each playbook's metadata by hand and recalculates file checksums and sizes, and he notices oversized playbooks only when someone complains.

Under the non-normative SDK guidelines of SEP-2640, the MCP Skills Extension proposal created 2026-04-23, a server SDK takes over these chores once a skill (a directory with a `SKILL.md`) is registered. The SDK:

- reads the `SKILL.md` frontmatter to populate resource metadata
- serves file content on `resources/read`
- answers `skills/get`, which returns one skill's entry by URI
- answers `skills/list`, the enumeration method, where the server's skill set is bounded
- computes entry digests and sizes from the registered files
- warns when a registered skill exceeds the extension's limits

With an SDK that follows these recommendations, Tomás points it at each directory and retires his script.